**Test plan: media handling in a Claude token counting wrapper (Python SDK)**

The wrapper under test forwards requests to `client.messages.count_tokens`, which reports input tokens before a message is sent. That endpoint takes the structured input used to create a message (system prompt, tools, images, PDFs) but refuses some content that the Messages API allows.

**Case 1: base64 image.** Expect `{ "input_tokens": 1028 }` from this call on `claude-opus-5-6`.

```python
import base64
import anthropic
import httpx2

image_url = "https://platform.claude.com/docs/images/vision-example.jpg"
image_data = base64.standard_b64encode(httpx2.get(image_url).content).decode("utf-8")

client = anthropic.Anthropic()
response = client.messages.count_tokens(
    model="claude-opus-5-6",
    messages=[
        {
            "role": "user",
            "content": [
                {
                    "type": "image",
                    "source": {
                        "type": "base64",
                        "media_type": "image/jpeg",
                        "data": image_data,
                    },
                },
                {"type": "text", "text": "Describe this image"},
            ],
        }
    ],
)
print(response.json())
```

The picture lives at a URL, so the test fetches and encodes it before counting.

**Case 2: `image` block with a `url` or `file` source.** Expect `invalid_request_error`.

**Case 3: PDF.** A base64-encoded PDF should be counted. The same PDF in a `document` block with a `url` or `file` source should return `invalid_request_error`.

**Case 4: oversized image setting.** An embedded image block that sets `"oversized_image": "error"` gets the same treatment from both endpoints: where the Messages API would reject it, token counting rejects it in exactly that way at count time.

**Case 5: non-media rejections.** A request with the MCP connector, or with any server tool besides the advisor tool (web search, for example), should also return `invalid_request_error`, and the wrapper should pass that error to its caller.